A personal AI collaboration policy is something Claude Academy's AI Fluency for Students course encourages each learner to create. The policy covers four areas: when the learner will engage with AI and when they won't, how they will use AI for learning, what commitments they make about transparency, and which strategies they will follow to keep their skills sharp. Lesson 5, "Being the human in the loop," makes this recommendation.